Yuki is building a calendar reminder for a robotics club so that members know when their Claude API keys run out. Her date parser works on most keys but throws an error on some, where the end date is empty.

The Claude API's `APIKey` object has two time fields. `created_at` records when the key was created, and `expires_at` records when it expires. Both are RFC 3339 datetime strings, a standard text format for timestamps, such as `2024-10-30T23:58:27.427722Z`. The difference is that `expires_at` may be `null`, which means the key never expires. Yuki's code should test for `null` before parsing and skip the reminder for those keys. `created_at` is always a string, so it needs no such check.